Some emails call for a response, while others are FYI, meaning they are sent for information only. Telling those two groups apart is the job that the Claude marketplace listing for Superhuman Mail assigns to one of the product's three features for keeping up with email. The feature that makes this separation is called Auto Labels.